A Python program that needs a one-word verdict on a user's stored OAuth token can get it from Claude Managed Agents, a beta feature that keeps such tokens as `mcp_oauth` credentials in vaults. The verdict is `"valid"`, `"invalid"` or `"unknown"`, and it arrives in `validation.status`. Producing it requires two IDs, the credential's and its vault's, both handed to the SDK method `mcp_oauth_validate` under `client.beta.vaults.credentials`:

```python
validation = client.beta.vaults.credentials.mcp_oauth_validate(
    credential.id, vault_id=vault.id
)
if validation.status == "invalid":
    print("Ask the end user to re-authorize")
```